A Zoom App can keep an internal alias for its base URL, with the origin of the deployed app as its value. The Zoom Apps SDK reference in the partner-built Zoom plugin for Claude (anthropics/knowledge-work-plugins on GitHub) marks this alias as optional. It is listed separately from `ZOOM_APP_URL`, the URL loaded by the Zoom client, and its `.env` key is `ZOOM_APP_BASE_URL`.